A data engineer's nightly Zoom export repeats every failed call, including malformed ones. He wants repeats only for server trouble and rate limits.

In the common-errors reference of the partner-built Zoom plugin for Claude, `retryWithBackoff` retries only errors with status 500 or above or status 429. It rethrows anything else at once, along with the error on the final attempt. Defaults are 3 for `maxRetries` and 1000 for `baseDelay`. The wait is `baseDelay * Math.pow(2, attempt - 1)` milliseconds, doubling each time, plus jitter, a random extra of up to 1000 ms. The `sleep` helper pauses for the given milliseconds.

```javascript
async function retryWithBackoff(fn, maxRetries = 3, baseDelay = 1000) {
  for (let attempt = 1; attempt <= maxRetries; attempt++) {
    try {
      return await fn();
    } catch (error) {
      const isRetryable = error.status >= 500 || error.status === 429;
      
      if (!isRetryable || attempt === maxRetries) {
        throw error;
      }
      
      const delay = baseDelay * Math.pow(2, attempt - 1);
      const jitter = Math.random() * 1000;  // Add randomness
      
      console.log(`Retry attempt ${attempt} after ${delay + jitter}ms`);
      await sleep(delay + jitter);
    }
  }
}
```